A staff attorney supervising a consumer clinic keeps sending student motions back for the same reasons: the heading is laid out wrongly for the county court, and a service step is missing. She would like first attempts to arrive closer to what the local judge expects.

In Anthropic's claude-for-legal repository, the legal-clinic plugin addresses this at setup. Its `cold-start-interview` skill has Claude ask for filing guides and local court rules, meaning anything that tells students how to format a caption, where to file and what the local judge wants. From these, Claude is told to take caption format, service requirements and local motion practice quirks. The drafting command `/draft` applies them, with the aim that first drafts are "jurisdictionally correct from the start."

She hands over those guides in Part 4 of `/legal-clinic:cold-start-interview`. The outputs remain drafts for student analysis and attorney review.